To use less context, Claude Code 2.1.346 began saving large results from background MCP (Model Context Protocol) tools to a file. A result counts as large when it is over 50,000 characters. That threshold isn't fixed for every tool, because a tool can raise it for itself by using `anthropic/maxResultSizeChars`.